# One Zoom Cloud Recording, Step by Step

This timeline traces a recording through the `RecordingManager` C++ class in the Zoom plugin's Windows cloud recording example, found in Anthropic's knowledge-work-plugins repository. The Zoom Video SDK flow has four steps: check `canStartRecording()`, call `startCloudRecording()`, handle consent in `onCloudRecordingStatus()`, and call `stopCloudRecording()`. Throughout, the member `m_isRecording` records whether the class considers a recording active.

**1. The check.** The application calls `StartRecording()`, which begins with `CanStartRecording()`. That method fetches the recording helper and calls `canStartRecording()`. If the check fails, `startCloudRecording()` is never called.

**2. The start call.** `startCloudRecording()` returns success and `StartRecording()` returns true. The flag is still false at this moment.

**3. The status callback.** `onCloudRecordingStatus()` delivers a status together with an `IZoomVideoSDKRecordingConsentHandler*`. When the status is `RecordingStatus_Start`, the flag finally becomes true. If the handler pointer is non-null, the example accepts consent automatically, and its comment warns that a production application may want to ask the user:

```cpp
if (handler) {
    // Automatically accept recording consent
    // In production, you may want to prompt the user
    handler->accept();
    std::cout << "Recording consent accepted" << std::endl;
}
```

**4. The end.** A successful `stopCloudRecording()` sets `m_isRecording` back to false. The flag also goes false when either `RecordingStatus_Stop` or `RecordingStatus_DiskFull` arrives.